While reviewing git history, Henrike notices that some recent commits end with a co-author line naming the tool and no particular model. Her team points its coding tool at a third-party model through a custom address, and she wants to know whether something is misconfigured.

Nothing is. A commit trailer is a line at the end of a commit message, and Claude Code 2.1.251 changed the default one for cases where the active model isn't a recognized Claude model. In those cases the trailer is:

```
Co-Authored-By: Claude Code
```

The changelog's example is exactly Henrike's setup: third-party models behind a custom `ANTHROPIC_BASE_URL`. The condition is the active model, so this default applies whenever that model is not one that Claude Code recognizes as a Claude model.